Picture a graduate student with a nearly finished olympiad proof: every lemma holds except one stubborn case. He assumes that closing it will take hours of heavy calculation.

The math-olympiad skill in anthropics/claude-plugins-official describes this situation as the archetype for deep mode, its single-agent fallback with no time limit. A focused agent receives the proven-so-far state together with a note such as "one case of Lemma 5 is open." It then finds a 3-line argument that the case split had been obscuring. According to the skill, this often takes under 10 minutes and almost no computation. The skill states the purpose directly: deep mode "is about giving the problem sustained attention, not throwing compute at it."